The `usage` and `stats` objects are separate parts of the example response from the Claude API's beta Get Session (Amazon Bedrock) endpoint, which retrieves a Managed Agents session. `usage` covers active time, tokens, cache activity, a `list_cost` with a string `amount` and a `currency`, and server tool requests. `stats` holds only `active_seconds` and `duration_seconds`.

```json
"stats": {
  "active_seconds": 0,
  "duration_seconds": 0
},
"usage": {
  "active_seconds": 0,
  "cache_creation": {
    "ephemeral_1h_input_tokens": 0,
    "ephemeral_5m_input_tokens": 0
  },
  "cache_read_input_tokens": 0,
  "input_tokens": 0,
  "list_cost": {"amount": "2500", "currency": "USD"},
  "output_tokens": 0,
  "server_tool_use": {
    "web_fetch_requests": 0,
    "web_search_requests": 3
  }
}
```